A freelance developer is building a booking tool for a yoga studio, and her calls to Zoom keep failing with numbers she can't interpret. She wants one place that explains what each number means and what to do about it.

The Zoom plugin has that reference. It is a partner-built Claude plugin in Anthropic's knowledge-work-plugins GitHub repository, made for planning, building and debugging Zoom integrations. Its rest-api skill includes a troubleshooting file at `partner-built/zoom-plugin/skills/rest-api/troubleshooting/common-errors.md`.

The file covers Zoom REST API error codes, HTTP status codes and their solutions. It has tables for the 2XX success, 4XX client error and 5XX server error statuses, a table of Zoom's own numeric codes, and detailed scenarios such as an expired token or missing scopes. She can look up the HTTP status first and then the Zoom code from the response.